**Getting one reply from Claude without tool use**

Sometimes an application wants a single response in which Claude uses no tools. Emptying the tool list would make earlier thinking invalid on Claude models with preserved thinking, Claude Sonnet 5.6 and Claude Haiku 5.5 among them, so the request keeps sending the same `tools` value and adds one field:

```json
{
  "tool_choice": { "type": "none" }
}
```

The Claude API setting that disables tools for that request is `tool_choice` with the type `none`.